**Q: I've set all the OpenTelemetry variables for Claude Code. What should I look for to confirm that data is really flowing?**

That depends on which signals you export. If your setup exports metrics, check your backend for `claude_code.session.count`. Claude Code emits that metric when a session starts, so you don't have to do anything beyond launching `claude`. If your setup is logs-only, with no metrics exporter, the session count isn't the thing to check. Submit a prompt in Claude Code instead, then look in your backend for the `claude_code.user_prompt` event. When nothing arrives, start Claude Code with `claude --debug-file <path>` and read the log it writes.